**Q: I'm the admin and I've been told to set up Claude Desktop on Microsoft Foundry. Where do I start?**

Start with Anthropic's deployment guide. In its June 22, 2026, announcement about Claude Desktop on AWS, Google Cloud, and Microsoft Foundry, Anthropic points admins to this guide, which walks through three topics: single sign-on (SSO), policy templates, and pre-rollout validation, the checks made before employees receive the app. If you would rather have help, you can also contact your account team, and Anthropic says it will help you plan the rollout.